**Why is `model` null on some assistant messages in my Compliance API local session export? I expected it only to be empty for users.**

Look at the `provenance` field on those messages, which records how the content was captured. In local session transcripts (sessions on users' machines, available to Claude Enterprise organizations), `model` names the model that served an assistant turn captured from the Claude API, for example `claude-opus-5-6`.

It is `null` in two situations: on user messages, and on any assistant message where `provenance` is set. History asserted by the client (`client_asserted`) and markers generated by the endpoint (`synthetic_marker`) weren't produced by a model, so there is nothing to name. For unavailable content (`content_unavailable`), the serving model is unknown.